A developer at a game studio is porting a token-consumption report from the Claude API to Claude Platform on AWS. He has swapped the hostname and the signing, and he is comparing his request line by line to see whether anything is still missing.

One header is. The example request for Get Token Usage By Dimension (`GET /v1/organizations/analytics/usage`, in beta) on Claude Platform on AWS adds `anthropic-workspace-id`, filled from an environment variable:

```bash
-H "anthropic-workspace-id: $ANTHROPIC_AWS_WORKSPACE_ID"
```

His original script had no such line because the Claude API example does not send this header, and neither does the Google Cloud (Anthropic managed) example. In the AWS request it sits alongside the SigV4 options, the `x-amz-security-token` header, `anthropic-version: 2026-10-21` and `anthropic-beta: analytics-usage-cost-2026-08-24`. He sets `ANTHROPIC_AWS_WORKSPACE_ID` in his environment and includes the header in the AWS version of the report.